**Comparison: provenance for events and provenance for legal assertions in `/chronology`**

Anthropic's litigation-legal plugin, published in the GitHub repository anthropics/claude-for-legal, has a `/chronology` skill that marks where each statement in a matter timeline came from. It distinguishes assertions about what happened from assertions about the law, and both need provenance.

| | Timeline entries | Legal assertions |
|---|---|---|
| What is covered | Every dated event in the chronology | Legal conclusions, deadlines and computed dates, wherever they appear |
| Typical origin | Retrieved documents | Model knowledge, unless sourced |
| When sourced | File path, Bates number, MCP connector or declared document-storage source in the Sources column | `[computed from: <rule cited with tag>]`, or a research-connector tag if retrieved in the session |
| Other tags | `[web search — verify]`, `[model knowledge — verify]`, `[user provided]` | `[model knowledge — verify]`, `[user provided]` |

On the timeline side, the inline tags are for events or dates that can't be traced to a retrieved document, with `[user provided]` used when the user stated the fact in-session.

The legal side reaches the Gaps section, the Key events section and the Theory tie lines, along with any statute of limitations, tolling event, filing deadline, discovery cutoff or privilege determination. A "key event" line that characterizes a fact's legal significance is treated as analysis and must be tagged. An untagged statute-of-limitations window defaults to `[model knowledge — verify]`.

According to the skill, entries tagged `verify` have a higher fabrication risk than document-sourced ones and should be checked first. Claude is told never to strip or collapse the tags, because they are counsel's fastest signal about what to verify before an entry goes into a brief or statement of facts.